**Q: Claude Code usage under claude.ai plans: what are my reporting options, by plan?**

The Claude Code Analytics API omits usage from Claude subscription plans, so choose one of three other routes.

- **Claude Enterprise Analytics API:** reports Claude Code activity for Claude Enterprise organizations and isn't available on other plans. It uses an Analytics API key instead of an Admin API key.
- **Analytics dashboard in claude.ai:** available on Team and Enterprise plans.
- **OpenTelemetry export:** works on any plan.

An Enterprise organization can use all three. A Team organization has the dashboard and OpenTelemetry export. For Pro or Max sign-ins, OpenTelemetry export is the only one of the three that applies.